**Pre-deployment checklist: can this stack use Claude's thinking feature?**

Thinking lets Claude reason through a problem before answering. Run these four checks before relying on it in a new deployment.

**1. The model is supported.** Match the model ID against this table.

| Family | Model IDs that support thinking |
|---|---|
| Fable | `claude-fable-5-2`, `claude-fable-5-1`, `claude-fable-5` |
| Mythos | `claude-mythos-5-2`, `claude-mythos-5-1`, `claude-mythos-5`, `claude-mythos-preview` |
| Opus | `claude-opus-5-6`, `claude-opus-5-5`, `claude-opus-5`, `claude-opus-4-8`, `claude-opus-4-7`, `claude-opus-4-6`, `claude-opus-4-5-20251101` |
| Sonnet | `claude-sonnet-5-6`, `claude-sonnet-5-5`, `claude-sonnet-5`, `claude-sonnet-4-6` |
| Haiku | `claude-haiku-5-5`, `claude-haiku-4-5-20251001` |

**2. The platform offers it.** Thinking has stable status on each of these:

- Claude API
- Amazon Bedrock
- Amazon Bedrock (bedrock-runtime)
- Claude Platform on AWS
- Claude Models on Google Cloud (Anthropic managed)
- Claude Models on Google Cloud (Google managed)
- Microsoft Foundry

**3. The on/off behavior matches what the code assumes.** With the Messages API, thinking is on unless the request says otherwise. The off switch is `thinking: {"type": "disabled"}`, and it works only on models that accept that value, so support for thinking does not by itself mean that a model can have it disabled. In cases where thinking is off by default, the request has to set `thinking` to turn it on. Repeat this check whenever the model ID changes.

**4. The data retention status is recorded in full.** Thinking is eligible for zero data retention (ZDR). The eligibility carries an exception: restrictions apply to Covered Models. Write down both halves, since "eligible" alone is incomplete.